`avatar-edit-not-regenerate.md` is a reference file of the QuickDesign skill in the anthropics/claude-plugins-community repository. One of its rules covers UGC (user-generated content) image prompts for `nano-banana-2` that carry several references, such as a creator's avatar plus a side view and a top view of a product. The file tells Claude to keep an edit-style verb in that case, meaning a prompt that modifies the avatar photo rather than composing a new frame. The product photos stay pixel anchors through `@Image2` and `@Image3`, and the verb at the top of the prompt is the only thing that changes:

```
Edit @Image1: add a beige low-top sneaker matching @Image2 / @Image3 exactly
```